Setting up a Slack channel for Claude Tag with Terraform takes two pieces of information: which channel it is, and how it is configured. The first is given as Slack's channel and workspace identifiers, and the second as values such as `enabled` and `instructions`. In the Anthropic Terraform provider these go in `slack` and `settings`, neither of which can be omitted from `anthropic_beta_claude_tag_slack_channel`. Inside the resource block, with sample IDs, they look like this:

```terraform
slack = {
  channel_id   = "C0456EFGH"
  workspace_id = "T0123ABCD"
}
settings = {
  enabled      = true
  instructions = "Keep replies short."
}
```